# How Claude Code depends on standard input and standard output

The interactive interface of Claude Code needs a terminal for both display and keystrokes. Standard output (stdout) and standard input (stdin) fail in different ways, and each has its own message.

**When stdout isn't a terminal.** Bare `claude` starts the interactive UI only if stdout is a terminal. With stdout redirected, or in a console that isn't a real terminal, such as PowerShell ISE and some IDE output panes, it runs non-interactively. That mode is the one `claude -p` uses, and it requires a prompt, so the error mentions `--print` although nobody typed the flag:

```text
Error: Input must be provided either through stdin or as a prompt argument when using --print
```

For interactive work, the remedy is a real terminal. Windows Terminal or the PowerShell console replaces ISE, and an IDE's integrated terminal replaces its output pane.

**When stdin isn't a terminal.** Running `claude` without `-p` asks for an interactive session, which must read keystrokes. Its stdin may have been piped, redirected, or supplied by the program that launched it. The message for this situation begins `Claude Code can't read the keyboard here`, and whether it appears depends on the platform.

On Windows, Claude Code can't yet fall back to the console for input. It writes the message to stderr and exits with code 1 without starting the interface. The message advises running `claude` directly in Windows Terminal, PowerShell, or Command Prompt with no piping or redirection.

On macOS and Linux, Claude Code takes keystrokes from `/dev/tty`, starts the session, and treats any piped text as the first prompt. The message shows up there only if `/dev/tty` can't be opened, and then its first line names `/dev/tty` in place of the Windows wording.